**Q: It looks to me like each AGRI catalog gets its own create tool in the Claude connector. Am I reading that right?**

You are. The agri-mcp.tcit.cl connector lets Claude maintain seven catalogs in AGRI, the cloud farm-management platform, and its Claude marketplace listing shows a create tool for every one:

- Cost centers: `agri_create_cost_centers`
- Employees: `agri_create_employees`
- Paddocks: `agri_create_paddocks`
- Products: `agri_create_products`
- Providers: `agri_create_providers`
- Task types: `agri_create_task_types`
- Warehouses: `agri_create_warehouses`

Two names are easy to confuse. `agri_create_task_types` adds entries to the task type catalog, whereas `agri_create_tasks` creates the tasks themselves. Catalog actions, like all others in this connector, run with the connected user's permissions.